**My understanding is that big companies don't usually settle on just one way of using Claude on AWS. Is that right, and does Anthropic's AWS webinar get into it?**

That matches what Anthropic says. According to its on-demand webinar "Enterprise Transformation with Claude on AWS: Paths to Production", most enterprises end up running more than one path, and the session covers why, along with which path fits which workload. The paths are Claude Platform on AWS, Claude on Amazon Bedrock, Claude Enterprise in AWS Marketplace, and Claude Desktop on Amazon Bedrock. The webinar also shows what Claude Code looks like live on each path, and it covers how real customers chose, what they were solving, and what shipped.